Something is off in Hana's Claude Code session, but the symptom matches none of the troubleshooting topics she has read. She leads a mobile app team, has connected a couple of MCP servers, and doesn't know whether the trouble lies in her setup or in one of those servers.

Two commands typed inside Claude Code give her a starting point:

```
/doctor
/mcp
```

`/doctor` runs a setup checkup: an automated check of her installation, settings, extensions and context usage. It proposes fixes that it can apply after she confirms. `/mcp` shows the status of her MCP servers. If `claude` would not start at all, she would run `claude doctor` from her shell instead.